Success and trouble are easy to tell apart once you finish linking an AWS account, Google Cloud project, or Azure subscription in Anthropic's Verification Portal. Open the account's page and read its status. The value that confirms success is **Linked**. For anything else, including an error, note what the portal displays and look it up in Linked cloud accounts troubleshooting, the page that pairs what the portal shows with its fix.